**For prompt caching, does it matter at which point I deliver a finished job's output?**

Usually it doesn't. With async tools on the Claude Messages API, the late result (the later `tool_result` for a call that you first answered with `status: "running"`) goes at the end of `messages`, so what's already cached normally stays unchanged.

Timing matters in these situations:

- **After an empty response, or a response that you left out of `messages`:** the late result can invalidate the cache from the previous result on.
- **Right after a response that ends at a `compaction` block:** it can invalidate the cache from the call's latest result before that block on.

If a cache miss follows a late result, look at the response that came just before it.